**The Customer Support plugin for Claude**

Customer Support is a plugin listed in the Claude marketplace. Its listing describes it as turning Claude into a "support co-pilot" for a team. The plugin's work covers triaging tickets, drafting responses, escalating issues and researching customer context. It also builds the team's knowledge base by turning resolved issues into self-service content.

A user reaches these functions through slash commands, which are short instructions that begin with a forward slash. The plugin has five of them: `/triage`, `/research`, `/draft-response`, `/escalate` and `/kb-article`.

Triage is the function that deals with tickets as they come in. The word refers to sorting incoming requests by kind and by urgency. The plugin triages with structured categorization and priority assessment, so an incoming ticket is both placed in a category and weighed for priority. The `/triage` command categorizes tickets and routes them.

The plugin can get its context in two ways. According to the marketplace listing, the richest experience comes from connecting four kinds of tools: a support platform, a CRM (customer relationship management system), a knowledge base and a project tracker. These connections are not a precondition for use. A team can instead provide context manually and work with the frameworks built into the plugin.